**Limiting the MCP Apps skill to one Claude Code project**

When only one project needs Claude Code to scaffold MCP Apps, the Model Context Protocol's interactive UI applications, the `create-mcp-app` skill can be copied from a clone of the ext-apps repository into that project instead of the global `~/.claude/skills/` directory.

macOS/Linux:

```bash
mkdir -p .claude/skills && cp -r ext-apps/plugins/mcp-apps/skills/create-mcp-app .claude/skills/create-mcp-app
```

Windows PowerShell:

```powershell
New-Item -ItemType Directory -Force -Path .claude\skills | Out-Null; Copy-Item -Recurse ext-apps\plugins\mcp-apps\skills\create-mcp-app .claude\skills\create-mcp-app
```

Both commands target the project-level skills directory, `.claude/skills/`.